**One project thread, two session records**

A thread in Claude's new projects experience that runs on someone's machine may appear twice in a Claude Enterprise Compliance API export: once from the local session endpoints and once from the remote ones. Nothing in either record points to the other. The remote side covers the project's conversation and all of its threads, each as one or more sessions that show the project owner in `user`, a `null` `agent_id`, and the project ID in `claude_project_id`. Recognize them by `product_surface` equal to `claude_projects`.